The agent playbook from Anthropic's forward deployed engineering (FDE) team includes training for the people who will work with an agent as part of planning its rollout. Those people need to know four things: what the agent does, what it does not do, how to escalate, and how to override it. The playbook adds that they should understand overriding the agent is expected rather than a sign that something has gone wrong.